A product manager who is new to shipping code wants her AI coding partner to tell her when a plan has holes, and she isn't sure how to ask for that. Michael Carpenter, Director of Product at Twilio, recommends writing collaboration guidelines early. On day four of the Feature Factory, the development system he built with Claude Code, he put this into CLAUDE.md, the file that loads into context every session:

"We are collaborators working together on technical problems. Communication should be direct, professional, and collegial. It's encouraged to push back with evidence when you disagree."

Carpenter said he never revised the passage, and he called it the most important instruction in the entire project. The product manager can follow his example by adding guidelines of this kind to her own CLAUDE.md in the first days of work.